**Parsing a list of environments**

Code that handles the reply from the Claude API's beta `GET /v1/environments` call (List Environments) needs two things from it: the environments themselves, and a way to request more. The environments arrive as an array in which every item is a `BetaEnvironment` object, and that array sits under `data`. The token for requesting more can be a string or null, so the parser has to accept both. That second top-level field is called `next_page`.

```
data: array of BetaEnvironment
next_page: string or null
```